Business units differ, and a company deploying Claude Enterprise may be tempted to give each one its own goal. Those differences are better handled later, in how the rollout is phased and which audiences are measured. At the outset, a large company and a small one alike should state one specific ambition that covers the whole company, and that ambition forms the success half of the rollout objective.